To tell the Claude API which RBAC (role-based access control) Group to return, a caller puts the group's ID, as a string, at the end of the URL path. For a group with the ID `rbac_group_012rppKaSVsmTo6NqRDXQXNF`, the request is:

```
GET /v1/organizations/rbac_groups/rbac_group_012rppKaSVsmTo6NqRDXQXNF
```

That final segment is the path parameter `rbac_group_id`, the only path parameter that Get RBAC Group takes. The endpoint is listed under the beta organization endpoints and serves Claude Enterprise organizations only.